**Q: I'm the Owner of our Team org. Where do I require trusted devices for Remote Control, and what happens to people mid-session?**

Go to **Organization settings > Capabilities > Remote sessions** (claude.ai/admin-settings/capabilities) and turn on **Require trusted devices**. An Owner on a Team or Enterprise plan can do this for every member.

Tell members first, because it affects their Claude Code Remote Control sessions in two ways:

- **New sessions**: connecting to a session that starts after the toggle is on needs an enrolled browser, phone, or desktop app.
- **Running sessions**: those already running aren't fully protected, and they can disconnect from Remote Control. Anyone who sees `Trusted devices now required` should start a new Remote Control session.